**Verified-domain condition in the Compliance API Activity Feed**

The Activity Feed of the Compliance API records activities, some of which belong to a member's account. Examples of these are sign-outs, account deletions, and sign-ins by email link or social login. Starting November 13, 2026, the feed recorded them only when the member's email address was on a domain verified by the parent organization. Verifying additional domains brought their members into the recording, with the warning that verifying a domain can affect SSO.